Two customers whose data lives in Snowflake directed part of their Anthropic commitments toward Snowflake, and they did so using the Claude Marketplace. Anthropic reported this in the customer spotlight accompanying the marketplace's launch on September 23, 2026. The two companies it identified were Power Digital and ThoughtSpot.